**The "Continue with Claude" dialog can show up from the Connectors Directory and from chat suggestions. Do I need a separate handler for each entry point?**

One handler is enough. In the beta flow that lets people sign up for your application while adding your connector in Claude, the authorization request that Claude sends your server is identical no matter which place displayed the dialog box. A person who found your connector by browsing the directory and a person who accepted a suggestion in chat produce the same kind of request. Build your authorization endpoint to handle it once, including the `idp_hint=claude` parameter that **Continue with Claude** adds, and every place that shows the dialog box is covered.